**Once I finish the problem-selection workflow in Anthropic's bio-research plugin, what should I walk away with right away?**

The scientific-problem-selection skill, part of the bio-research plugin in Anthropic's knowledge-work-plugins GitHub repository, lists five immediate outcomes that it expects after a scientist completes the workflow. They are a clear project vision, an honest risk assessment, contingency plans, communication materials ready, and confidence in problem choice. The skill is a conversational framework for deciding which research problem to work on. These five items are its stated expectations for the point at which the workflow ends, and it lists separate expectations for the 6-month and 2-year marks.